**Prefill stopped working after a model upgrade**

*I've long ended my requests with a partial assistant message to steer the output. It works on every Claude model, right? Claude Opus 5.6 gives me a 400.*

It doesn't work on every model. That technique is a prefill: an `assistant` message placed last in `messages`. The Claude API accepts one only on Claude 4.5 and earlier models, and only when the model isn't retired on the platform that you use. Any request to a retired model fails.

Every other model, Claude Opus 5.6 included, responds to a prefill with a 400 error, so you need an alternative. End `messages` with a `user` message. Then use structured outputs for JSON that follows a schema, or describe the format that you want in the system prompt.